**Users upload big photos to our app. If Claude's Messages API would refuse one, can I find out earlier, at the token counting step?**

Yes, when the embedded image block sets `"oversized_image": "error"`. The token counting endpoint (`messages/count_tokens`) rejects such a block at count time exactly as the Messages API would reject it, so the failure shows up before you try to create the message. Your counting code should be ready to handle that rejection instead of always expecting an `input_tokens` value. Send the image as base64 for this check, because the counting endpoint separately returns an `invalid_request_error` for any image block with a `url` or `file` source.